In the Enterprise Frontier Safeguards beta, the grace period is the time during which a workspace still serves requests although Anthropic can't write Sealed Safety Data (encrypted prompts, responses, and model reasoning) to your bucket. It runs for up to 24 hours, and the limit is the same for Amazon S3 and Google Cloud Storage buckets. Once it has passed, Anthropic might refuse requests to that workspace.